A security reviewer is handed a proposal to let an AI agent prepare advisors for client meetings. His first question is what happens when a client emails over a document, since nobody at the firm controls what is written in it.

The Meeting Prep Agent managed-agent template in Anthropic's anthropics/financial-services repository starts from the position that client-provided documents and inbound emails are untrusted. It divides the work into three tiers: `profiler`, `news-reader` and `pack-writer`. Only `news-reader` touches untrusted documents. The `profiler`, which holds the CRM and CapIQ connectors, does not, and neither does `pack-writer`, the tier that can write files. For his review, this means the tier that reads outside content is separate from the tier with connectors and from the tier with write access.